Pelanor uses Claude in its own operations as well as in its FinOps product for cloud cost management. According to Anthropic's case study, the company had been using Claude.ai across the organization since launch. The same case study reports that Claude Code saw universal adoption across Pelanor's development team within days of Claude Code's release.